The final report of `/claude-api hillclimb`, written when the loop of eval-driven changes to a Claude-powered app ends, is what lets the user trust the diff enough to merge it. To do that job, it has to be specific about why each change helps. An entry such as "reworded the system prompt" is not enough, because it records an edit without giving the reason that the edit works.